**Who said what: two Braintrust executives on AI in recruiting**

Anthropic's case study of Braintrust, an AI-powered recruiting platform that uses Claude, quotes two of the company's leaders. Their statements express their own views and experience.

**Elena Luneva, Chief Product Officer**

- *On application volume.* Describing how popular roles are overwhelmed with applications, Luneva said that "over 800 applicants might apply to a role, and only 10% are real."
- *On the recruiter's job.* She argued that "AI is actually making things more human. You get rid of the fluff, the box-checking, the vanilla questions and recruiters can focus on finding the right person for the job."
- *On bias.* Her claim was: "With LLMs or AIs, there's no bias from past experiences, so you get built-in diversity by seeing previously unseen candidates." LLMs are large language models.

**Emma Teng, Head of AI and Data**

- *On why Claude was chosen.* According to Teng, "Claude's ethical AI and safety-first design made it more attractive than other models."
- *On AI-conducted interviews.* Teng observed that recruiters would love to talk with more candidates but that doing so takes a great deal of time. When AI conducts the interviews, she said, they can spread their net a little wider, and she concluded: "This is a win-win for recruiters and talent."

The two executives' remarks overlap on who gets seen. Teng's wider net and Luneva's previously unseen candidates both describe more people being considered for a role.